**Finding the right training policy for your Claude account**

Which Anthropic training rules apply depends on the kind of product in use. Someone working through Claude for Work or the Anthropic API is using a commercial product and should read the separate article that Anthropic provides for commercial products. A person on the Free, Pro or Max plan is using a consumer product, and that remains true when they code with Claude Code from such an account. For that group, the relevant Anthropic Privacy Center page is the consumer article "Is my data used for model training?"